A front-end developer goes through the tools that her team's shopping server offers to the hosted agent. She finds search, cart and order tools, but none of the presentation tools from the agent's manifest and nothing for loading skills. She suspects a broken setup.

Both absences are intended in the storefront-mcp-server of anthropics/commerce-agents, the MCP server that a hosted shopping agent on Managed Agents calls. Presentation tools are custom tools in the manifest, `shopping-agent/agent.yaml`, which lists 7 of them. The host application executes them, so the MCP server serves none; her app receives `agent.custom_tool_use` from the hosted agent.

There is also no `load_skill` tool, because the Managed Agents platform loads skills itself. The server's job is limited to its 13 storefront tools.